A webhook subscription in Claude Managed Agents links an endpoint to a particular `data.type` value, such as `deployment_run.failed`. It takes effect only for events emitted while it exists. Anthropic delivers an event to the endpoints subscribed to its type at the moment of emission, and an event emitted with no subscriber is never delivered. Subscribing afterwards does not backfill the earlier events, so add each type to the endpoint before you need it.